**`WorktreeCreate` hook output**

`WorktreeCreate` is a hook event in the Claude Agent SDK with a required output. A callback registered for it must return `hookSpecificOutput.worktreePath`. The `hookSpecificOutput` object is the part of a callback's return value that controls the current operation, and the fields it holds depend on the event type. For this event, `worktreePath` is the field that has to be present.